"Saying nothing because nothing was verified is how the clock runs out." The warning concerns suspect parts that may have shipped while nobody has checked the customer locations. Shipment is plausible when orders for those parts were promised before today or a customer is named on the nonconformance report (NCR). The response is a customer notification drafted as conditional on a shipment check, with that check listed as an action awaiting an owner, `escape_possible` set and `escape_detected_at` left null. The warning and the steps come from `ncr-writeup` in Anthropic's Claude for Manufacturing plugin.